**Maintenance window plan: a gateway that rejects streamed calls**

*System:* self-hosted Claude Managed Agents, calling the model through a model gateway.
*Symptom:* all turns fail.

**Before the window: confirm the cause.**
- Verify the gateway's address and credential.
- Read the gateway's log. If it shows part of the request being refused, the fix is to make the gateway meet the model gateway requirements.
- Check whether the gateway refuses streamed calls. With streaming on, such a gateway fails every turn.

**Go or no-go.** Ask the gateway's owner whether it can be made to accept streamed calls. If it can, make that change and cancel this plan. Continue only if it can't.

**During the window, in this order:**

1. *Timeouts.* Raise the read timeouts of the gateway and its proxies so that they match `limits.model_call_timeout`, which is 20 minutes by default.
2. *Cleanup.* If the server uses a provider other than `gateway`, remove every setting that `gateway` doesn't accept. `inference.model_fallback` is one of them. A server that still has such a setting won't start on `gateway`.
3. *Provider.* With those settings gone, switch to the `gateway` provider. Skip this step and the cleanup if the server is already on it.
4. *Streaming.* Set `inference.gateway.streaming` to `false` and apply the change.

**If the server doesn't start after step 3:** look for a setting that step 2 missed.